`amount` in a row from List Effective Spend Limits, the Claude API endpoint `GET /v1/organizations/spend_limits/effective` for Claude Enterprise organizations only, is the member's effective limit. Unless it is `null`, it is a non-negative integer written as a decimal string, counted in the minor unit of `currency`, which for USD means cents. `currency` itself is the ISO 4217 code of the organization's billing currency, and it sets the unit for `period_to_date_spend` as well.